Yellow, blue and green distinguish cell types on a cost of capital worksheet defined in Anthropic's financial-services GitHub repository. Yellow flags hardcoded inputs such as beta, the risk-free rate, cash and total debt. Blue flags two calculated results, the cost of equity and the after-tax cost of debt. Green is used for the output, the weighted average cost of capital (WACC). The stock price, share count and tax rate are links back to the workbook's DCF (discounted cash flow) sheet. This marking scheme belongs to the WACC sheet template of the `dcf-model` skill in the model-builder plugin.